**Why did my prompt or tool task get cancelled?**

Anthropic's Python reference loop for Claude Managed Agents (beta sessions API, Python 3.11 or later, `anthropic` 2.19.0 or later) gives every approval prompt (`confirm`) and every custom tool execution (`run`) its own asyncio task, stored under the key (step, call ID). After each live event it recomputes the keys from its pending calls and cancels tasks whose key is gone. An `approved_by_user` dialog or a `call_tool` implementation can therefore be interrupted for any of these reasons.

- **A decision was processed.** The first processed `user.tool_confirmation` is saved with `states.setdefault` and cannot be overwritten. If it says `allow` for a custom call, the `confirm` task ends and a `run` task begins, even when another client sent it.
- **The subagent's thread stopped.** `session.thread_status_terminated`, or `session.thread_status_idle` with a stop reason other than `requires_action`, removes every pending call with the same `session_thread_id`. The thread's status may be the stream's only sign that the server closed a subagent's call.
- **The session went away.** `session.status_terminated` and `session.deleted` clear all pending calls, and the task update that follows cancels the prompts and tools attached to them.
- **The turn ended.** This branch also clears them:

```python
case "session.status_idle":
    done = event.stop_reason.type != "requires_action"
    if done:
        calls.clear()
```

- **The loop is exiting.** It leaves normally when `sessions.retrieve(session.id).status` is `"terminated"` at connection time, or when the turn is done, and then cancels whatever tasks remain. A later `session.status_running`, `user.message` or `user.define_outcome` resets `done` to False.

An idle event whose stop reason is `requires_action` cancels nothing, at session or thread level.